**What starts the replacement process for an MCP Lead Maintainer? What if they can't resign themselves?**

SEP-2085 (created 2025-12-05) defines two triggers for Lead Maintainer succession in the Model Context Protocol project, and they cover a departure for any reason. Normally, the process begins with written notice from the Lead Maintainer who is leaving. When that person is unable to give notice, it begins instead once the remaining Lead Maintainer(s) or the Core Maintainers determine that the Lead Maintainer cannot continue serving. The determination route is tied to the case where notice can't be provided. As a Final SEP, SEP-2085 records the accepted design and omits any later changes.